`.claude/settings.local.json` is the Claude Code settings file to edit when a project enables a plugin that you don't want on your own machine. It has higher precedence than the project's `.claude/settings.json`, so setting the plugin's id to `false` there overrides the project's `true`. The user settings file, `~/.claude/settings.json`, can't do the same job, because project settings override user settings and the plugin would still load.